**Q: If my workflow fires but there's no prompt and nobody mentioned @claude, Claude Code Action falls back to some default task, doesn't it?**

It doesn't; in that case no action is taken. Claude Code Action determines its mode with a three-step rule:

1. If the `prompt` input is provided, it runs in agent mode, the mode for automation.
2. If there is no `prompt` but @claude is mentioned, it runs in tag mode, the mode for interaction.
3. If neither is present, it takes no action.

Your situation is the third case. The rule is given in the experimental features documentation of anthropics/claude-code-action, which warns that experimental features are unstable, not supported for production use, and may change or be removed at any time.